SlidesGPT, a presentation plugin in the Claude marketplace, is used in three steps according to its listing. First, the user names a topic that the presentation should be about. SlidesGPT then generates the presentation slides. Finally, the user can export those slides to PowerPoint. The user handles the first and last steps, and the plugin does the slide generation in between.